**Where does the error show up when a Go stream from Claude fails?**

I expected `client.Messages.NewStreaming` to hand me an `err` alongside the stream, the usual Go way. It gives me one value. Where am I supposed to catch failures?

**Answer:** The Anthropic Go SDK exposes Messages API stream errors through `stream.Err()`, which you call after the `stream.Next()` loop has ended:

```go
stream := client.Messages.NewStreaming(ctx, params)
defer stream.Close()

for stream.Next() {
    event := stream.Current()
    fmt.Println(event)
}
if err := stream.Err(); err != nil {
    log.Fatal(err)
}
```

`NewStreaming` is assigned to the single variable `stream`, and `Next()` is only the loop condition, so the check below the loop is where you learn about a stream error. Place it before any code that treats the streamed response as complete. The `params` value is your `anthropic.MessageNewParams`.